An agent for a shipping dashboard is calling a carrier's API far more than expected. The developer wants to take its key away right now without rebuilding anything.

Claude Managed Agents (beta) keeps secrets as credentials in vaults. Archiving or deleting the vault, or the single credential, removes the secret from running sessions with no restart needed. The removal may take effect after a delay, so he should allow for one.

Pulling the secret is only part of the response. The sessions themselves keep running, so he also sends each one a `user.interrupt` event to stop the model response. And if the agent already used the carrier key to fetch a token, that token stays in the sandbox after the credential is gone. When a key might be exposed, the further step is to rotate it at the service that issued it, which here is the carrier.